**Reminders gone silent after an organization change**

Devon works an IT help desk at a firm that deploys Claude Desktop with its own model provider. After the organization's ID changed, the app copied employees' Cowork tasks. Now a payroll clerk reports that her reminder to check a bank file hasn't come, although the app was open all day.

The reminder is waiting. When Claude Desktop copies tasks because the organization's ID changed, a reminder in a copied task holds until the user has sent a message in that task. Devon tells the clerk to open the copied task that holds the reminder and send a message there. He passes the same advice to anyone else who relies on reminders in copied tasks.